# How to fetch every member of a Workspace with curl

The List Workspace Members endpoint of the Claude API returns members one page at a time. These steps walk forward through the pages until none remain.

**1. Request the first page.** Put the Workspace ID in `WORKSPACE_ID` and your API key in `ANTHROPIC_API_KEY`. The key travels as a bearer token in the `Authorization` header.

```bash
curl https://api.anthropic.com/v1/organizations/workspaces/$WORKSPACE_ID/members \
    -H 'anthropic-version: 2026-10-21' \
    -H "Authorization: Bearer $ANTHROPIC_API_KEY"
```

**2. Keep the members.** They are in the response's `data` array.

**3. Check `has_more`.** This boolean tells you whether more results lie in the direction you requested. When it is `false`, you have reached the end and can stop.

**4. Copy `last_id`.** It holds the final ID in `data`, and it is the value to use as the cursor for the following page. Store it in a variable such as `LAST_ID`.

**5. Send it back as `after_id`.** This optional query parameter takes an object ID, and the endpoint replies with the page that comes immediately after that object.

```bash
curl "https://api.anthropic.com/v1/organizations/workspaces/$WORKSPACE_ID/members?after_id=$LAST_ID" \
    -H 'anthropic-version: 2026-10-21' \
    -H "Authorization: Bearer $ANTHROPIC_API_KEY"
```

**6. Repeat steps 2 to 5.** Each response brings a fresh `last_id`, so replace `LAST_ID` on every round. Sending the same cursor again would ask for the page after the same object once more.